After switching a workflow to a different authentication method or provider, you may want proof of where the scan's model requests went. Once a scan has run, this one-line check shows the single host that those requests can reach, with `RUN_ID` standing for the workflow run:

```bash
gh run view RUN_ID --log | grep -oE 'ALLOWED: [a-z0-9.-]+:[0-9]+'
```

It is the provider check for the Claude Security Plugin's GitHub Action, `anthropics/claude-plugins-official/plugins/claude-security`.